**`CwdChanged` and `FileChanged` hook events in Claude Code**

`CwdChanged` and `FileChanged` are two hook events, meaning events that Claude Code hooks can respond to. Both were added together in Claude Code 2.1.83, released on March 25, 2026. Their stated purpose was reactive environment management, and direnv was the example given of the kind of use they were meant to support.